**Editing Claude Docs live or reaching them from connected tools**

Collaborating live in Claude Docs (a type of Claude artifact) and accessing Claude Docs from a connected tool can both depend on the IP address that the request comes from. In a Claude Enterprise organization that has approved a list of addresses, neither is available from an address outside that list. The restriction comes from IP allowlisting, an Enterprise-only feature, whose limits don't apply to externally shared artifacts.